**Port or no port? Asking about the two MCP hostname lists in the self-hosted Claude Managed Agents settings file.**

It depends on the list. Entries in `mcp.allowed_hostnames` may include a port, and should whenever the host runs services besides the Model Context Protocol (MCP) server. Entries in `mcp.private_hostnames` are bare names with no port:

```yaml
mcp:
  allowed_hostnames:
    - mcp.internal.example.com:443
  private_hostnames:
    - mcp.internal.example.com
```

The port on the allowed entry limits what agents can be aimed at. Leave it off, and any person able to save an agent can direct that agent to whichever port they like on the host. The private list is for names that resolve into `10.0.0.0/8`, `172.16.0.0/12`, or `192.168.0.0/16` and whose DNS records you control.